Lucía runs a small company that sells scheduling software to dental offices. Her developer built an assistant with the Claude Agent SDK for Python, and it is about to move from an internal experiment to a feature for paying customers. She wants to know which agreement applies once outsiders use it.

Use of the Claude Agent SDK for Python is governed by Anthropic's Commercial Terms of Service, found at https://www.anthropic.com/legal/commercial-terms. The terms also apply when the SDK powers products and services that a business makes available to its own customers and end users, which is Lucía's case.

There is one exception. The Commercial Terms do not govern to the extent that a specific component or dependency is covered by a different license, as indicated in that component's LICENSE file. Lucía reads the Commercial Terms and asks her developer to check those LICENSE files.